**Which Claude Console role changes limits on Claude Platform on AWS**

Four tasks in the Claude Console for Claude Platform on AWS share a role requirement. They are capping monthly spend for the organization or a workspace, asking for higher rate limits, opening **Compliance** to switch on the Compliance API, and using the **HIPAA compliance** card under **Data retention**, which is offered to organizations that hold an active private offer. Of the console's two roles, Admin and Developer, these tasks call for Admin.